A volunteer maintains the Android app for a community language exchange, which embeds Zoom calls. Some members carry phones that are many years old, and she wonders whether trimming the build would leave them out.

The deciding factor is the phone's CPU architecture. According to the SDK Size Optimization guide in the Zoom plugin (Anthropic's `knowledge-work-plugins` repository), most modern Android devices, from 2017 and later, use `arm64-v8a`. The guide advises including `armeabi-v7a` only when an app needs to support older 32-bit devices.

If she does need those older phones, she names both architectures inside the `ndk` block of the app module's `build.gradle`:

```gradle
abiFilters 'arm64-v8a', 'armeabi-v7a'
```

If she does not, `abiFilters 'arm64-v8a'` is enough. The cost of keeping both, in Zoom Developer Forum figures that the guide cites, is an install package of about 97 MB instead of about 71 MB.